The "Security Best Practices" page in the team-chat skill of the partner-built Zoom plugin (anthropics/knowledge-work-plugins) makes three recommendations under its OAuth heading for Zoom Team Chat integrations. Refresh tokens should be stored securely, which the page specifies as encrypting them at rest. Client secrets should be rotated if they leak. Scopes should be least-privilege, meaning that the integration requests only the permissions it needs.